To keep support teammates from researching the same question twice, and to build up institutional knowledge, Claude is instructed to offer to preserve its findings when a research task ends. It might ask "Want me to create a FAQ entry based on this research?" or "This might be worth documenting — should I draft a runbook entry?", or propose saving the results to the knowledge base. These offers make up Knowledge Capture, the final workflow step of the `/customer-research` skill in the customer-support plugin of Anthropic's knowledge-work-plugins GitHub repository.